**I'm writing the EKS node group for self-hosted Claude Managed Agents. Can I call the gVisor containerd handler whatever I like and wire up my own RuntimeClass?**

Name the handler `runsc`. On Amazon EKS, the node group needs gVisor's `runsc` runtime registered as a containerd handler with exactly that name. The chart registers the `gvisor` RuntimeClass against that handler, so your part is on the nodes.

Those nodes also need a label and a taint:

```text
label: cma.anthropic.com/sandbox-node=true
taint: cma.anthropic.com/sandbox-node=true:NoSchedule
```

Set `platform` to `eks` in `cma-values.yaml`. The cluster also needs the upstream Agent Sandbox controller with its extensions and a network plugin that enforces NetworkPolicy.